While moving a recipe-suggestion app into a Google Cloud project, a developer writes a small helper that adds a provider prefix to each model name and appends an `@` followed by a date, assuming that a cloud provider needs decorated names.

That helper should be deleted if the app runs on Claude Models on Google Cloud (Anthropic managed), the Claude API that Anthropic operates and customers reach through a Google Cloud project. The platform takes the Claude API's own model IDs, with no prefix and no `@` date separator. Valid examples are:

```
claude-opus-5-6
claude-sonnet-5-6
```

A configuration file that already holds `claude-sonnet-5-6` for direct Claude API calls holds the right spelling for this platform too. The recipe app passes the string through unchanged, with nothing added before or after it.